A catering company's Java back office needs a new row in its "events in preparation" table each time the agent launches a large multi-stage job. The developer currently asks the agent to print a summary and parses the reply.

When the agent has dynamic workflows turned on, Claude Managed Agents (beta) announces each workflow run on the session's stream with `workflow_run.created`. The event has what the row needs: the run's identifier, its `name`, its `description`, and `phases`, the phases declared for the run. In Java the identifier `workflow_run_id` is `workflowRunId`; PHP has `workflowRunID`, and C# and Go have `WorkflowRunID`.

The row should be inserted on this event without waiting for a status. A status event does follow creation, but after an interrupt it might not, and a row that depends on it could be missing.